A shared skill in Claude, available on Team and Enterprise plans, arrives inactive. It appears in each recipient's skills list grayed out until that person enables it, whether it was shared with specific people or with a group (group sharing is Enterprise-only). Sharing with specific people also creates a link that opens the item for anyone it's shared with, and the skill displays the sharer's name as its owner.